The term progressive disclosure names the staged way that Claude loads an Agent Skill, a directory of instructions, code and reference materials on Claude Platform. Metadata (the Skill's `name` and `description`) loads at startup. The instructions in `SKILL.md` load when the Skill is triggered by a matching request. Bundled files load as needed. The effect is that the context window holds only relevant content at any given time.